Sync code and async code can each read a Claude Messages API response incrementally when the project is built on the Anthropic Python SDK, because that SDK supports both kinds of stream. Developers who want more than one streaming approach to choose from will find that in the Python SDK and in the TypeScript SDK. For PHP developers, the Anthropic PHP SDK's route to streaming is `createStream()`.